A provost weighing a campus-wide purchase worries that people will try an AI assistant once and then drift away. She wants usage figures from a school that has already done it. Syracuse University offers one data point. In October 2025 it gave every student, faculty member and staff member a Claude license. Anthropic's case study reports that every category of user then showed steady growth from October through April. Peak daily active users among students rose 394%. Staff rose 214%, and faculty rose 146%. Students grew the most, and faculty, whom the university was bringing along with voluntary workshops and open discussion forums, grew the least of the three groups.